Running Claude Managed Agents in a self-hosted environment does not restrict where `web_search` and `web_fetch` can go, and neither does `unrestricted` networking. Among the networking choices, only `limited` constrains them. A developer who wants a restriction that holds whatever the environment puts it on the tool itself, in that tool's entry within the `configs` array of `agent_toolset_20260401`. The fields for this are the domain filters: `allowed_domains` for the only reachable hosts, or `blocked_domains` for hosts to shut out.